**Who is behind this browser tab?**

Omar's property-management tool sends landlords from their assistant to a web page to finish a sensitive step. Once the browser opens, his server sees a page load with no obvious sign of which landlord it is. His stopgap is a "Confirm your name" box.

Sending the user out to that page is URL mode elicitation in the Model Context Protocol (MCP), and the MCP server MUST verify who opens the URL before accepting information, since an attacker could pass the link to a victim. A typed name does not do that, because unverified identification can be forged.

According to the 2026-07-28 MCP specification, verification is typically done by leveraging the MCP authorization server to identify the user, through a session cookie or equivalent in the browser. Omar can drop the name box and have the page identify the landlord from that browser session.